`client.beta.sessions.events.stream` can be reopened on a Claude Managed Agents session (beta) after its budget is raised. A `session.status_running` event marks the resume, `agent.tool_use` events show the continued work, and `session.status_idle` with `stop_reason.type` equal to `end_turn` means the agent finished. The Claude Cookbook session ended at $1.83 of a $5.00 cap. In Python:

```python
BETAS = ["managed-agents-2026-04-01"]
with client.beta.sessions.events.stream(session.id, betas=BETAS) as stream:
    for ev in stream:
        if ev.type == "session.status_running":
            print("[resumed]")
        elif ev.type == "agent.tool_use":
            print(f"[{ev.name}]")
        elif ev.type == "session.status_idle":
            print(f"[idle] stop_reason={ev.stop_reason.type}")
            break
```